An observability engineer wants more detailed traces from Claude Code sent to a separate collector. She added the collector's address to the repository's project settings so the whole team would pick it up, and nothing arrived.

The variable is `BETA_TRACING_ENDPOINT`, the OTLP/HTTP endpoint for detailed beta tracing, and Claude Code ignores it in project and local settings. It has to be set in the shell, in user settings or in managed settings. It works together with `ENABLE_BETA_TRACING_DETAILED=1`:

```bash
export ENABLE_BETA_TRACING_DETAILED="1"
export BETA_TRACING_ENDPOINT="<otlp-http-endpoint>"
claude
```

With both in place, logs and traces go to that endpoint instead of to the configured exporters. This is a redirection, so dashboards that depend on logs and traces from the existing exporters stop receiving them from those sessions.